**What can I actually do with federation issuers through the Claude API? I'm looking for the list of operations.**

The Claude API's Federation Issuers endpoints offer five operations: create an issuer, list issuers, get one issuer, update one and archive one. All five sit under the path `/v1/organizations/federation_issuers`.

```
POST /v1/organizations/federation_issuers
GET  /v1/organizations/federation_issuers
GET  /v1/organizations/federation_issuers/{federation_issuer_id}
POST /v1/organizations/federation_issuers/{federation_issuer_id}
POST /v1/organizations/federation_issuers/{federation_issuer_id}/archive
```

In order, those requests create, list, get, update and archive. The last three name a specific issuer by putting its `federation_issuer_id` in the path. Each of the five calls needs an OAuth access token carrying the `org:admin` scope, and an Admin API key is not accepted for any of them.